# Troubleshooting: problems right after a Claude Team to Enterprise migration

**Nobody can reach Claude on the start date of a sales-assisted migration.** This is expected while provisioning is in progress. After the migration completes, have all users, including admins and standard users, log out and back in so that sessions refresh and cached legacy settings are cleared.

**One member is still locked out.** Check the seat assignment. Some users show as "No seat assigned" after migration because they weren't mapped to a seat tier automatically, and they have no access until an admin corrects the assignment. Verify every user's seat after the cutover, with particular attention to the highest-usage members.

**More seats are needed.** After initial setup, an Owner or Primary Owner can add them: go to Organization settings > Organization and access and click "Manage" under Total seats.

**A feature that worked on Team is gone.** Features that are on by default on Team plans may be off by default on Enterprise. These capabilities start out off:

- Skills, along with the dependent Skill creation and Skill sharing (public and within the organization)
- Code execution and file creation
- Claude Design, Claude Slides and Claude Docs, found in Organization settings > Artifacts
- Standalone Claude Design at claude.ai/design
- Claude in Chrome

**Members can't find the custom skills they built.** The migration didn't delete them. Custom skills created on the Team plan stay in the organization and return when an admin re-enables skills. The other default-off capabilities behave the same way: switching the setting on restores access to the existing content.